**Seeing which web tool results supply fetchable URLs**

To find out whether URLs that turn up in web_search or web_fetch results may be fetched by an agent, read the agent through the Anthropic Terraform provider's `anthropic_beta_agents` data source. The answer takes one of four forms. Two of them are bare markers with nothing nested inside: `all` and `none`. The other two, `except` and `only`, name particular tools in a list called `tools`. These forms are the variants of the read-only attribute at this path:

```
items.tools.agent_toolset_20260401.configs.web_fetch.url_sources.server_tool_results
```